Asked to find a workplace-services company that had started applying AI to its own operations in 2023, an industry analyst lands on Ricoh USA. The company offers workplace solutions and digital transformation services designed to manage and optimize the flow of information across businesses. According to Anthropic's announcement of August 23, 2023, Ricoh USA was using Claude 2 on Amazon Bedrock to infuse generative AI into its operations. Claude 2 was Anthropic's newly available model on Amazon Bedrock, a fully managed service that makes foundation models accessible via an API. In the analyst's report, Ricoh USA can appear beside LexisNexis Legal & Professional and Lonely Planet, the other two teams Anthropic named that day.